At a fitness studio, the engineer who maintains the online class page notices that instructors are thrown out of the join almost immediately. The server was written months ago by someone else, and she suspects that what it signs differs from what the page sends when someone clicks join.

That suspicion lines up with a check in the Zoom plugin's Meeting SDK runbook, part of Anthropic's knowledge-work-plugins repository. The Zoom Meeting SDK signature is generated on the server from a payload, and the runbook says to confirm that the `meetingNumber` and `role` in that signature payload match the ones in the join request.

Her task is to compare both values on both sides: the `meetingNumber` and `role` that the signature endpoint signed, and the `meetingNumber` and `role` that the frontend passes when joining. The runbook's decision tree names a signature payload mismatch as one cause of a join that fails quickly.